Suppose an MCP (Model Context Protocol) server on the 2026-07-28 schema wants its `tools/list` response to count as stale right away. It sends a lifetime of `0`; the response SHOULD then be treated as stale, and the client MAY fetch again whenever it needs the tools. If the server sends `300000` instead, the client SHOULD treat the list as fresh for 300000 milliseconds after receiving it. Both cases are set through `ttlMs` in `ListToolsResult`.